Legal, sales and ops teams that use SpotDraft every day may want contract context without stepping out of their workflow. One plugin in the Claude marketplace says in its listing that it was built for these teams and for that need. It is the SpotDraft plugin, which gives Claude a connection to the team's contracts in SpotDraft.